**Telemetry differences after Claude Code 2.1.347**

If your OpenTelemetry data from Claude Code shows model names without a `[1m]` tag, or failed requests with no response ID, the December 14, 2026 release (2.1.347) explains it. The tag was removed from `gen_ai.request.model`, and `gen_ai.response.id` switched to holding the message ID, which failed requests lack. Both attributes belong to `claude_code.llm_request` spans. Exporting also changed: HTTP exports retry when the collector is unreachable, and endpoints may use an IPv6 address or include `user:password@`.